# Snippet tools and agentic tools compared

Anthropic's article on the key benefits of transitioning to agentic coding, together with the FAQ at its end, separates two kinds of AI coding tool. Traditional tools assist with pieces of code. Agentic tools, such as Claude Code, execute whole tasks.

| Aspect | Traditional AI coding tools | Agentic coding tools |
|---|---|---|
| What they consider | Immediate context | The entire project |
| How they work | Suggest code | Plan implementation approaches and execute complete workflows autonomously |
| What they produce | Individual functions or code snippets | Tested, integrated features |
| Project conventions | The developer ensures the code follows them | Features follow established patterns |
| Integration and testing | Handled by the developer | Part of what is delivered |

A related contrast concerns access. Web-based chatbots analyze snippets pasted into a browser, whereas Claude Code works in the terminal or IDE and can both read and modify the full codebase. Anthropic describes it as the most comprehensive solution for developers making the move to agentic coding.

Large changes are where the article says Claude Code particularly shines. If a data model refactor touches dozens of files, Claude Code ensures that every reference updates correctly, that all type definitions align, that database migrations handle edge cases, and that tests cover the new structure. Anthropic says this systematic approach catches subtle issues that might slip past initial review and cause production problems later.

Duration is another trait the FAQ assigns to agentic tools: they can work for extended periods, keeping context and building on earlier work. Its example is Rakuten's seven-hour autonomous refactoring session, offered as a demonstration of sustained technical work without human intervention. How long a session lasts depends on task complexity and project requirements.